To decide what to teach next, a teacher needs to see what students are thinking, and short checks aligned to standards can bring that to the surface. Claude for Teachers, from Anthropic, has a skill for building such checks, with math as the subject available at its launch. Its name is Check for understanding.